At an architecture studio, staff ask that updates wait while they are working in Claude Desktop. The studio's administrator also has to decide on Live Artifacts and on the project coordinator.

Claude Desktop v18.57950.1 (2026-12-08), an entry that also covers 18.57950.0, added an MDM (device management) key for each decision:

- `autoUpdaterIdleRestartHours` (integer) is the auto-update hold while Claude is in front.
- `liveArtifactsEnabled` (boolean) allows Live Artifacts.
- `projectCoordinatorEnabled` (boolean) is the project coordinator setting.

For non-MDM users or Bootstrap, the JSON is as follows, with a number in place of the placeholder:

```json
{
  "autoUpdate": { "idleRestartHours": "<integer>" },
  "artifacts": { "liveEnabled": true },
  "workspace": { "projectCoordinatorEnabled": true }
}
```

Some computers got 18.57950.0 first. `projectCoordinatorEnabled` was new in 18.57950.1 and was not in 18.57950.0, so he confirms the exact version on each machine.